The office manager at a landscaping company has been using Claude to pull reports, handle invoicing, and look up payroll. She hears that something new came out for QuickBooks and asks what it can do that her current setup cannot.

What she has is the QuickBooks connector, which existed before December 8, 2026 and covers reports, invoicing, and payroll lookups. On that date Anthropic launched the QuickBooks in Claude plugin, built in partnership with Intuit. The plugin adds read and write access to the general ledger, which is the master record of a business's transactions. With it she can ask Claude to do work such as categorizing transactions and reconciling accounts. She reviews and approves the changes before they are saved, and the actions are recorded in QuickBooks.